**Q: I keep a list of which Claude API features count as zero data retention. Which column does the remote MCP thing go in?**

Put it under "not eligible." The feature is called the MCP connector: it lets the Claude Messages API connect to remote Model Context Protocol (MCP) servers without a separate MCP client. It is not eligible for zero data retention (ZDR), and its data is retained according to the standard policy. If your list also tracks release status, record the MCP connector as beta. So the row reads: MCP connector, beta, ZDR not eligible, standard retention policy.